# Checklist for the first half of setup: Claude Models on Google Cloud (Anthropic managed)

Work through this list in order to get a Google Cloud project subscribed to Claude Models on Google Cloud (Anthropic managed) and its services enabled.

**Before touching anything**

- [ ] If you have an existing discount, you have contacted your Anthropic or Google Cloud account representative. Usage that has already happened can't be discounted afterward.
- [ ] You are permitted to purchase in Google Cloud Marketplace on the billing account.
- [ ] You are permitted to enable services on the project.
- [ ] You hold an IAM role that lets you open the Claude Console, which the final setup step requires.

**In Google Cloud Marketplace**

- [ ] You found the **Claude Models on Google Cloud (Anthropic managed)** listing, clicked **Subscribe** and completed the purchase.
- [ ] You went back to the listing and clicked **Manage on Console**, which opens the Claude page in the Google Cloud console.
- [ ] You noted the way back to that page: open https://console.cloud.google.com/agent-platform/claude-platform, pick the project, then pick **Anthropic managed**.

**On the project, one time only**

- [ ] You enabled both required services from the Claude page, from **APIs & Services**, or with the first command below.
- [ ] The second command lists both service names.

```bash
gcloud services enable claude.googleapis.com \
  anthropic-managed-claude.cloudpartnerservices.goog \
  --project=my-project-id

gcloud services list --enabled --project=my-project-id
```

Put your own project ID in place of `my-project-id`. Setting up the Anthropic organization and opening the Claude Console come next.